**What the OAuth redirect URL carries in Claude for Microsoft 365**

A one-time authorization code and a random value are what appear in the URL after an OAuth 2.0 authorization-code sign-in from the Claude for Microsoft 365 add-ins. The code arrives in the `code` parameter and is not an access token. The random value, which the add-in created ahead of sign-in, arrives in `state`. Which address receives them depends on the flow: authorizing an MCP connector leads to `pivot.claude.ai/auth/gateway-callback`, while signing in with Google for Vertex AI leads to `pivot.claude.ai/auth/callback`.